**Two words of instruction, two thinking blocks gone**

Both earlier assistant turns can lose their thinking when a short instruction shows up on request three of a Claude API conversation with `claude-opus-5-6`. In Python, inside a loop over three user turns, this argument does it:

```python
system="Answer briefly." if turn == len(user_turns) else anthropic.omit,
```

Each thinking block was produced with no system prompt ahead of it, so each now fails the prefix check. Under `"drop_block"` (beta header `thinking-binding-controls-2026-08-01`), the response's `input_transformations` array lists `messages.1.content.0` and `messages.3.content.0`, or fewer if a turn had no thinking. The reason given for both is `prefix_binding_mismatch`.